**Self-hosted Claude Managed Agents: session history and ZDR**

Self-hosted Claude Managed Agents stores session history in the customer's own database. Anthropic's announcement of the private beta on November 12, 2026, also addresses zero data retention (ZDR): if the organization has ZDR in place with Anthropic, it applies to the requests sent to Claude in the same way as it does to any other Messages API call.